**Q: I serialize Claude's content blocks with `model_dump()` in Python, and the API rejects my compaction block when I send it back. I never edited it. Why?**

A plain `model_dump()` edited it for you. It adds `citations: null` and `text: null` to the `compaction` block, and the Claude API rejects the block in that form.

For on-demand compaction (beta header `compact-2026-09-04`), use `client.beta.messages` in the Python SDK and pass the response's `content` back as the assistant message. If your code calls `client.messages` and serializes blocks itself, use either of these, where `block` is the returned compaction block:

```python
block.to_dict()
block.model_dump(exclude_none=True)
```

Both avoid the added null fields that cause the rejection.